**`workspace_spend_limit_updated` in the Claude Compliance API**

`workspace_spend_limit_updated` is one of the activity types in the Compliance API activity feed, which is listed with `GET /v1/compliance/activities`. Its schema is the `WorkspaceSpendLimitUpdated` object. An activity of this type records that the amount of a workspace-level API spend limit was changed. The object has an `actor` field, an optional `id`, and an optional `type` field whose default value is `workspace_spend_limit_updated`.